**A teammate told me that pressing Stop over Remote Control while Claude Code's feedback dialog is open breaks sending. Is that still true?**

That describes versions before v2.1.281. On those releases, once a Remote Control **Stop** or an urgent cross-session message had arrived while the feedback dialog was open, every send failed with `Couldn't send feedback`.

If you're still running a version older than v2.1.281, the workaround has three steps: close the dialog, open it again, and send the report once more. On v2.1.281 or later, read the text that follows `Couldn't send feedback` to find the cause, such as a missing sign-in, refused credentials, or a timeout.